**End-to-end evaluation in the Claude Cookbook RAG guide**

End-to-end evaluation, in the Claude Cookbook's Retrieval Augmented Generation (RAG) guide published July 2, 2024, grades the final answers that a RAG pipeline produces. A judge model, Claude 3.5 Sonnet in the recorded run, compares each Generated Answer with a reference Correct Answer. It returns its reasoning in an `<explanation>` element, followed by an `<is_correct>` element holding true or false. Running accuracy is printed as the questions are processed.

```
<content>
<explanation>The Generated Answer is correct. ...</explanation>
<is_correct>true</is_correct>
</content>

Processed 70/100 questions. Current Accuracy: 0.7571
```